The `server_timeout_minutes` field controls how long the API works on one request, and with Resumable Messages (beta, header `resumption-2026-10-08`) it decides when a long turn can pause. On Claude Models on Google Cloud (Anthropic managed), pick a number between 15 and 29 inclusive. Requests on that platform can end after 30 minutes, and a request that ends this way carries no resumption token, the value needed to continue the turn. A timeout under 30 minutes gives the turn the chance to pause first.

```json
"server_timeout_minutes": 25
```